The canvas-design skill is one of the skills in the Document Skills plugin, listed in the Claude marketplace on claude.com. It creates visual art in .png and .pdf documents using what its description calls "design philosophy". The listing tells Claude to use it "when the user asks to create a poster, piece of art, design, or other static piece."